# Reading a log: three calls against a spreadsheet

Suppose Claude Opus 5.5, using the Claude API's computer use toolset (`computer_toolset_20260801`), selects a block of spreadsheet rows. The application's log records these `tool_use` blocks.

```json
[
  {"type": "tool_use", "id": "toolu_01A", "name": "left_click",
   "toolset_name": "computer", "input": {"coordinate": [500, 180]}},
  {"type": "tool_use", "id": "toolu_01B", "name": "scroll",
   "toolset_name": "computer",
   "input": {"scroll_direction": "down", "scroll_amount": 3}},
  {"type": "tool_use", "id": "toolu_01C", "name": "left_click",
   "toolset_name": "computer",
   "input": {"coordinate": [500, 300], "text": "shift"}}
]
```

**Finding the action.** No `action` field appears anywhere. The block's `name` is one of the 17 member tools, and `input` contains that member's parameters only. `"toolset_name": "computer"` marks the block as a computer action. Route on both values together, because a custom tool in the same request may reuse a member's name and a later toolset version can add members.

**The scroll.** `scroll_amount: 3` means three clicks of the wheel, not three pixels. `scroll_direction` is one of `"up"`, `"down"`, `"left"` or `"right"`. The call omits `coordinate`, so it happens at the current cursor position. The five click members (`left_click`, `right_click`, `middle_click`, `double_click`, `triple_click`) have the same fallback. `left_mouse_down` and `left_mouse_up` go further: they accept no input at all, so `mouse_move` has to place the cursor first.

**The final click.** Here `text` names a modifier, turning the call into a shift+click that extends the selection. Accepted values are `shift`, `ctrl`, `alt`, `super` (the Command or Windows key) and `+`-joined combinations such as `ctrl+shift`; `scroll` accepts the same optional modifiers. The keys stay down only for that one click or scroll, which is how this differs from `hold_key`.